To turn the question "What is the capital of France?" into a Claude API request in Java, a program states which model answers, sets the maximum tokens, and adds the prompt as a user message. The Anthropic Java SDK expresses the token value as a `long` literal, `16000L`, and closes the chain with `.build()`. All of these calls hang off `MessageCreateParams.builder()` in the package `com.anthropic.models.messages`, shown here for Claude Opus 5.6.

```java
MessageCreateParams params = MessageCreateParams.builder()
    .model("claude-opus-5-6")                          // model
    .maxTokens(16000L)                                 // long literal
    .addUserMessage("What is the capital of France?")  // prompt
    .build();
```